Deep in a long refactoring session, a game developer wants to adjust one Claude Code setting. She hesitates, because the last time she changed configuration from within a session it consumed a large share of the conversation's context.

The command she has in mind is `/update-config`, and Claude Code 2.1.326 made it much lighter in the terminal. It now uses about 13,000 tokens of context instead of 93,000, roughly 80,000 fewer. On 2.1.326 she can type this in her terminal session at the lower cost:

```
/update-config
```

A second improvement came with it: a rejected settings edit now quotes only the changed settings. The 13,000 figure is approximate, and the reduction is stated for `/update-config` in the terminal.